**MCP calls with the wrong credential after a vault cleanup**

Calls keep reaching the MCP server after an operator archives a vault, but now they carry a different credential or no credential at all. That is how running sessions in self-hosted Claude Managed Agents behave once a grant's vault or its credential is archived or deleted. For this reason, neither should be removed as a way to cut an agent off. The credential concerned has type `wag` and belongs to workload authorization grants, which are in beta.